Farid, an analyst, connects Claude Code to his company's remote export service through an MCP server and triggers a long job from a one-line script. The script exits while the export is still going, and he wonders whether the job died.

A `claude -p` run, Claude Code's non-interactive mode, doesn't wait for MCP work in the background. What happens to that work depends on its kind.

An MCP task on a remote server goes on after the run ends. To follow it again, Farid resumes that session, and not as a one-shot `claude -p "<prompt>"` run.

An MCP call that automatic backgrounding moved to the background is different: its result is lost when the run ends. His script shouldn't count on receiving such a result.